Claude Managed Agents is the subject of a hands-on build session listed among the Code with Claude sessions on claude.com. According to its listing, the session has participants deploy a production-ready agent, starting from scratch. Once the agent is deployed, they debug it and monitor it live, and that part of the work takes place in the developer console.